**Pasting the failure back: recovering from an incorrect result in Claude Code**

Pasting the failure back is the recommended recovery technique when Claude Code produces an incorrect result. Copy the failing test or the stack trace, paste it into the prompt, and ask Claude to address that specific failure. This replaces the habit of rephrasing the original request. It fits the broader guidance for Claude Code that relevant context, such as real error output, is more effective than elaborate prompting.